**What does Descript actually do, and where does Claude fit in?**

Descript is a video editing product built around one idea: editing a video should work like editing a document. You change the text, and the video updates to match your changes. Claude comes in through Underlord, Descript's AI agent. Underlord is powered by Claude and automates complex edits that users would otherwise have to carry out by hand. Descript first brought Claude into its product in mid-2024 for structured AI workflows, and later launched Underlord as a fully agentic system in which the model reasons about creative intent and coordinates dozens of tools.